**New to this. Our gateway team says we go through Google Cloud's Agent Platform. What do I set for Claude Code, and do I need a project and region if the gateway handles Google for me?**

You do need both, because Claude Code builds the project ID and the region into the path of every request it sends to the LLM gateway, the proxy your organization operates. Set these five variables in Bash or Zsh, with your own gateway address, project ID and region:

```bash
export ANTHROPIC_VERTEX_BASE_URL=https://llm-gateway.example.com/vertex
export ANTHROPIC_VERTEX_PROJECT_ID=your-gcp-project-id
export CLAUDE_CODE_SKIP_VERTEX_AUTH=1
export CLAUDE_CODE_USE_VERTEX=1
export CLOUD_ML_REGION=us-east5
```

PowerShell takes the same names in the form `$env:CLOUD_ML_REGION = "us-east5"`. The skip-auth variable tells Claude Code not to sign requests with Google Cloud credentials, since the gateway has those.